`'type' => 'enabled'` is the extended thinking setting for Claude models older than Claude 4.6. In the Anthropic PHP SDK it travels with `budgetTokens`, the thinking budget, which has two bounds: a minimum of 1024, and a value strictly less than the request's `maxTokens`. Claude 4.6+ models use adaptive thinking instead.

```php
$message = $client->messages->create(
    model: $model, // a model older than Claude 4.6
    maxTokens: 16000,
    thinking: ['type' => 'enabled', 'budgetTokens' => 8000],
    messages: [['role' => 'user', 'content' => 'Solve: 27 * 453']],
);
```